To look through a patent application's file wrapper, claims, citations, specification or response arguments from Claude, a user can add the IP Author plugin from the Claude marketplace. The same plugin handles examiner comparison and prepares research artifacts that can be downloaded. Its data includes US prosecution data alongside a global patent corpus, and its listing says qualified counsel should review the results.